**Q: Does the Anthropic client SDK talk to Claude in Amazon Bedrock as is, or is there something extra to install? Asking for Python, TypeScript, C# and Go.**

The client SDK supports Claude in Amazon Bedrock (the Messages API on the `bedrock-mantle` endpoint) through a Bedrock-specific package or module, so install that piece for your language. Python uses the `bedrock` extra of `anthropic`, TypeScript uses `@anthropic-ai/bedrock-sdk`, C# uses the `Anthropic.Bedrock` package, and Go uses the `bedrock` path under the v2 SDK.

```bash
# Python
pip install -U "anthropic[bedrock]"

# TypeScript
npm install @anthropic-ai/bedrock-sdk

# C#
dotnet add package Anthropic.Bedrock

# Go
go get github.com/anthropics/anthropic-sdk-go/v2/bedrock
```